Fewer form fields, clear next steps and trust signals near the calls to action are ways to reduce friction on a landing or product page. The copy itself should address the visitor as "you", put benefits ahead of features, limit jargon unless the audience expects it, and answer the reader's "so what?" in every section. Anthropic's marketing plugin, found in the knowledge-work-plugins repository, lists these web writing practices in its `content-creation` skill.